Tasks with verifiable exit criteria suit a Claude Code loop that has two possible endings: the goal is achieved, or the turn limit runs out. The user starts it by hand with a real-time prompt. To hold usage in check, the Claude Code team advises spelling out exactly what completion means and adding an explicit cap like "stop after 5 tries." The team calls this a goal-based loop, and the command behind it is `/goal`.